**Code review: a counting step and a batch step for saved Claude conversations**

The change under review counts tokens for saved `claude-opus-5-6` conversations on the Claude API, then submits them through the Message Batches API. The histories contain `thinking` blocks, and some were edited after those blocks were produced. Edited histories can fail the prefix check, which verifies that what precedes a thinking block hasn't changed. The author drafted this batch item fragment:

```json
{
  "block_binding": { "prefix_mismatch_behavior": "drop_block" },
  "params": {
    "thinking": { "type": "adaptive" }
  }
}
```

**Comment 1: move `block_binding`.** It sits beside `params` here, which is the wrong level. In a batch, the object goes within each item's `params.thinking`:

```json
{
  "params": {
    "thinking": {
      "type": "adaptive",
      "block_binding": { "prefix_mismatch_behavior": "drop_block" }
    }
  }
}
```

**Comment 2: don't assume the default always drops.** The author asked whether the setting could simply be left out. For a batch item with `prefix_mismatch_behavior` unset, the API discards the invalid blocks, but on some models it can let them through. Writing `"drop_block"` states the intent directly.

**Comment 3: give the counting call the same setting.** Claude API token counting accepts `thinking.block_binding.prefix_mismatch_behavior` too. It uses the beta header that Messages requests use, `anthropic-beta: thinking-binding-controls-2026-08-01`, so add that header along with the setting.

**Comment 4: label the number correctly.** The draft logs the count as "tokens in saved history." Once blocks are dropped, that label is inaccurate, because token counting omits dropped thinking blocks from its total. A label such as "tokens after dropped thinking blocks" describes what the figure measures.